**I marked the final block of every request. Shouldn't everything before it be cached?**

*My Claude API prompt is fixed support guidelines, then account details that differ per request. The `cache_control` marker is on the account block.*

That placement never hits. The cache is written only at the breakpoint, the block carrying `cache_control`. Because your marked block changes each time, the prefix hash never matches. The lookback, which checks for earlier cache entries, doesn't help: it finds only entries that previous requests wrote at their own breakpoints, not stable content sitting behind yours.

Mark the last block that stays identical across requests:

```text
support guidelines (static)    <- cache_control here
account details (varies)
incoming message (varies)
```

The same applies to timestamps or any other per-request suffix: the breakpoint goes at the end of the static prefix.